**Q: I'm new to this and honestly can't tell an agent from ordinary automation. I assume the Anthropic and Mesh-AI webinar on building with Claude in Europe skips those basics. Is that right?**

No, those basics are part of its stated agenda. "Building with Claude in Europe: Agent Fundamentals", the on-demand webinar from Anthropic and Mesh-AI, covers the difference between workflows and agents. It also takes up the philosophical foundations of "agency", and it addresses what makes truly agentic systems distinct from traditional automation, which is the exact question you are stuck on. The webinar is described as a technical deep-dive, but these conceptual topics are listed among the things that viewers will learn.